**Q: I'm writing an MCP server and figured that once a client opens the listen stream, I can just push every change event down it and let the client ignore what it doesn't care about. Any problem with that?**

A: Yes, that breaks the protocol. Under Model Context Protocol (MCP) version 2026-07-28, each notification type on a `subscriptions/listen` stream is opt-in. The client states what it wants in the request's `notifications` field, a `SubscriptionFilter`, and the server MUST NOT send any type that the client has not explicitly requested there.

Suppose the client sent this filter:

```json
"notifications": { "toolsListChanged": true }
```

Your server may deliver `notifications/tools/list_changed` on that stream. It must hold back `notifications/prompts/list_changed` and `notifications/resources/list_changed`, even when those lists change, because the client never asked for them.